While debugging a web service, Chen keeps asking Claude to look at the error log again, pasting new lines whenever something breaks. She wants Claude to notice them unprompted.

A monitor in a Claude Code plugin does this. It is a shell command that runs in the background for the whole session, and whatever it prints reaches Claude as notifications. With a command like `tail -F ./logs/error.log` saved in `monitors/monitors.json`, Claude can react to a log line or a status change without being asked to watch.

The command runs in a shell, in the session's current working directory, so `./logs/error.log` refers to the directory Chen is working in. It also runs with her full user permissions and outside the sandbox, which matters when she chooses the command. Monitors don't start in non-interactive mode with the `-p` flag.